Who sets the price of an agent session depends on where it runs. On Amazon Bedrock the bill comes from AWS, so Anthropic's published agent rates are the wrong basis for an estimate. In a self-hosted deployment, your Anthropic account team provides the pricing. Under Anthropic's listed rates, a session is charged for the tokens it consumes and for its runtime, the two billing dimensions of Claude Managed Agents.